**`inspect_zapier_actions` and `disable_zapier_action` after enabling**

`inspect_zapier_actions` and `disable_zapier_action` are the two Zapier MCP tools that the build-connector skill in Anthropic's small-business plugin calls after every `enable_zapier_action` call. The first reads back what is actually on. The second turns off everything the scope didn't name. The skill's goal is a shipped action list that matches the approved scope exactly, so that an owner who approved read-only lead pulls does not end up with a live delete action they never heard about.